Artifacts are a Claude feature for creating shareable apps, tools and games. A user describes an idea to Claude in conversation, and Claude builds the result, so the user does not need to write code. Anthropic's own summary of the feature, from its June 25, 2025 announcement, is that "Artifacts turn anyone into an app creator—no coding needed."